A systems administrator knows that some of her colleagues' Cowork work runs in the cloud. She wants a list of those sessions from Anthropic's Compliance API and sees two similar paths, one ending in `local` and one ending in `remote`. She needs to pick the right one.

The `remote` path is the match. In the Compliance API, remote sessions are Cowork sessions that run in Anthropic-managed cloud environments. List remote sessions returns them:

```
GET /v1/compliance/apps/sessions/remote
```

The listing spans the organizations the key may read, so what she sees is bounded by the key that makes the request. Local sessions have their own listing at `GET /v1/compliance/apps/sessions/local`. Once she has found a remote session of interest, its transcript is available from `GET /v1/compliance/apps/sessions/remote/{claude_remote_session_id}/messages`.